Five agent ideas stay off the interview menu that founders see, because none has yet been checked against an official example. One drafts investor updates from monthly metrics and notes. Another turns one question into a decision-ready brief with sources. A third clusters support tickets or reviews by root cause and gives the top-3 fixes. A fourth compiles a weekly cited digest of competitor changes. The last triages an inbox by bucketing emails and drafting replies, never sending them. Anthropic's launch-your-agent skill for Claude Managed Agents keeps them in the "Other ideas backlog" of `examples-bank.md`.